When a user asks to stop request `"123"`, a Model Context Protocol (MCP) client on version 2026-07-28 that issued the request can send this JSON-RPC message:

```json
{
  "jsonrpc": "2.0",
  "method": "notifications/cancelled",
  "params": {
    "requestId": "123",
    "reason": "User requested cancellation"
  }
}
```

The `jsonrpc` and `method` values are fixed, and `params` cannot be omitted. That object has the type `CancelledNotificationParams`, and the whole message has the type `CancelledNotification`.